**Your login page remains the fallback for connector users**

After a developer adds Claude as a sign-in option (beta) to an MCP connector, their ordinary login page still handles some connections. A person in a Claude mobile app, for instance, is never offered the Claude account choice and connects through that page the normal way. The same rule covers any situation in which Claude skips the choice, which it otherwise presents in the **How do you want to sign in?** dialog box.